Priya's platform team runs its services on Kubernetes and wants the company's Claude Code sign-in endpoint to live there too. Claude apps gateway, a private HTTPS endpoint that developers sign in to through an identity provider, has an Amazon EKS track in its AWS example. That example is for customer-managed infrastructure and isn't a supported production deployment.

Before starting, Priya needs:

- `kubectl` and `eksctl` installed locally.
- An existing EKS cluster with an IAM OIDC provider and the AWS Load Balancer Controller installed.
- The cluster on `$VPC_ID`, the example's VPC, so pods can reach the private endpoint of the Amazon RDS for PostgreSQL database.
- The `claude-gateway-db` security group admitting the cluster's pod or node security group in place of `$GW_SG`, the gateway security group that the ECS Fargate track uses.